Elena contributes to an open-source mapping library in the evenings. Her history is full of messages like "fix stuff", and after each change she still has to save it, send it to the remote and open a review request by hand.

For Git workflows, Claude Code has the official commit-commands plugin. The skills reference in the claude-code-setup plugin lists two skills for it, a skill being packaged expertise that Claude or the user can invoke. The first, commit, is best for creating git commits with proper messages. The second, commit-push-pr, covers the full commit, push and pull request workflow.

Elena installs the plugin with `/plugin install`. When she only wants a well-described commit, commit is the one to pick. When the change is ready for the maintainers to review, commit-push-pr handles all three steps.